**What governs visible reasoning and request constraints in the Claude API**

How much of Claude's reasoning an application sees is something that the developer can choose, and defaults exist for that choice. Hiding the reasoning text does not make a response cheaper, because thinking tokens are billed as output tokens whether they are shown or not. Separately, a request in which Claude reasons before answering has limits that apply to it. These two matters, the defaults for `display` and the limits that come with thinking, belong to the Claude API's thinking configuration, along with the `thinking` field.